**Q: I'd like to register my Claude Tag gateway under a sub-path of an existing host. If I skip the connection check, the console will take that address, right?**

It will not. According to the README of the Claude Tag gateway sample (anthropics/claude-tag-wif-gateway-sample), the audience, which the gateway checks on each incoming token, is the gateway's https root URL with no path or query string. The connection check sends its requests to that address itself. The console accepts only that address form, whether or not you skip the check. Skipping is meant for a gateway that is not yet reachable from the internet, and in that case no check runs.